The lab manager of a biotech startup filters the company's Claude usage by product. She wants to isolate the Slack usage and the scientists' usage, and the science number looks lower than she expected.

The relevant values belong to `BetaAnalyticsUsageCostProductFilter`, the product filter type for usage and cost in the Claude platform's beta organization Analytics API. `claude_tag` is Claude Tag, the Claude product in Slack, and in this type it is spelled with an underscore. `science` is Claude Science.

Her low number may come from where plugin use is recorded. Use of the Claude Science plugin in chat and Cowork can be reported under `chat`, `cowork` or `chat_cowork_unified` instead of `science`. If her scientists work through that plugin, she should look at those three values as well, because `science` alone may not include that usage.